**Why some model pins never trigger an update prompt in Claude Code on Amazon Bedrock**

No update prompt appears in Claude Code on Amazon Bedrock for a model pin that lives in the managed settings `env` block. An application inference profile ARN used as a pin is also left unchecked, since an administrator manages it. Starting with v2.1.354, the same holds when the pin sits in the `env` block of project settings, local settings, or settings supplied through `--settings`. These are the exemptions from Claude Code's startup model checks.